Whether a Claude Managed Agents deployment runs on a recurring cron timetable or only manually is visible in one attribute. Null marks a manual-only deployment, while a value means scheduled execution is enabled, and the cron variant carries computed timestamps for when it fires next and when it last ran. That read-only attribute is `schedule` on `anthropic_beta_deployment`, a data source in the public beta Anthropic Terraform provider.

```hcl
output "manual_only" {
  value = data.anthropic_beta_deployment.example.schedule == null
}
```